Every Slack channel starting with `inc-` was supposed to get incident tooling. Marcus, a reliability lead, set that up by name pattern, yet Claude keeps starting new incident threads on the company's own restricted machines.

In Claude Tag, a channel rule picks an environment (the setup script, variables, and network access for Claude's sessions) for channels whose names match a pattern, and it normally goes ahead of the workspace or **Slack** page setting it's for. It doesn't replace a self-hosted environment that's limited to some members, though. If such an environment is the workspace's or **Slack** page's setting that a matching channel would otherwise use, new sessions start there instead of on the rule's environment.

Marcus should check that setting under **Claude's access > Channels**. An Owner can choose an environment on an individual channel, which Claude checks first, or change the broader setting.